**Storing no refresh token with in-app Workforce Identity sign-in**

An organization that uses in-app Workforce Identity and lets Claude Code sign in through the browser instead of the Entra broker can stop the refresh token from being stored, at the price of a new sign-in at every token expiry. Any value entered in **Scopes** on the **Connection** page must exclude `offline_access`, and that field affects Claude Desktop too. The other setting to turn on has no effect on Claude Desktop's sign-in as long as the flow is `broker`. It is named **Omit offline_access**.